**A test run that could update real records**

Imagine a Claude API agent with a tool that updates records in a live database. Replaying its sample requests at several effort levels would execute that tool and alter real data. Such a tool has to be stubbed first, or the replay aimed at a scratch environment; failing both, only the harmless requests are swept and the limitation is reported. This precaution for effort sweeps is called the side-effect gate.